# How to start a Claude Code project from scratch

Use these steps to create a project in Claude Code Projects (public beta), where Claude coordinates one stream of work by starting worker sessions called threads.

**1. Open the Projects page.** In a browser, go to claude.ai/code/projects/browse. In the Code tab of the desktop app, select **Projects** in the left sidebar, in the sidebar's **More** menu, or in the tabs of **Your library**. Then select **New project** or **New**.

**2. Choose the scope.** Pick one stream of work you will keep adding to, for example everything it takes to keep one API under its latency target.

**3. Fill in the dialog.**

- **Name** is how the project appears in the **Projects** list.
- **What do you want to work on?** is optional. One line here becomes the goal Claude works toward in the conversation, such as "Hold p95 API latency under 200 ms". If you skip it, add a goal later in **Project settings > Memory**.
- **Context** is also optional. Click **+** for each GitHub repository the project works on and each file, folder, or Google Drive folder threads should read. Include the repositories most tasks need, not every one the work might touch. More can be added in **Project settings > Environment**.
- **Project coordinator** is a toggle that may appear. Leave it on, since switching it off produces a classic project, the earlier kind with no threads.

Standing rules for how threads should work do not belong in this dialog. They go in project instructions, which you set once the project exists.

**4. Click Create project.** The project conversation opens with a message box at the bottom for describing work.